`creating-lucid-skills` is one of the six skills in the Lucid plugin for Claude. It creates a reusable workflow skill for Lucidchart or Lucidspark, or improves one. The plugin's marketplace listing names three possible starting points: a task description, an example board, or existing instructions. One situation that the skill is meant for is a request from someone to write a Lucid skill.